# How to log the turns you interrupt in Claude Code

Claude Code's `Interrupt` hook event fires when an interrupt, such as pressing `Esc`, ends Claude's turn in the main conversation. You can use it to record the interrupted turn or to clean up afterward. These steps write one line to a file each time a person stops Claude.

1. Check your version. `Interrupt` needs Claude Code v2.1.335 or later. The command below also uses `jq`.

2. Add this entry to `.claude/settings.json`:

```json
{
  "hooks": {
    "Interrupt": [
      {
        "matcher": "user",
        "hooks": [
          { "type": "command", "command": "jq -c '{source, reason}' >> ~/claude-interrupts.log" }
        ]
      }
    ]
  }
}
```

3. Send Claude a prompt and press `Esc` while it is responding.

4. Open `~/claude-interrupts.log`. It should now end with `{"source":"user","reason":"stop"}`.

The command reads the event's JSON from stdin. Beyond the common input fields, that JSON carries `source`, `reason`, and an optional `via`. The `matcher` is compared with `source`, so `"user"` limits logging to that source. Remove `matcher` to record the other sources as well.

You don't have to wait for the hook to finish before sending your next prompt. Its `timeout` defaults to 30 seconds. Two situations leave no log line because the hook doesn't run: Claude Code is exiting, or you interrupted the turn by sending queued messages with `Ctrl+Enter`. Claude Code disregards the hook's exit code and its output, with `terminalSequence` as the only exception.